Start by noting which turns break on a self-hosted Claude Managed Agents server: all of them, or just those with lengthy answers. Failures confined to lengthy answers point to timing. A streaming server is likely behind a gateway that buffers, and a non-streaming server is likely hitting read timeouts that are set too low. Failures across the board point instead to the model gateway's address, its credential, a partial refusal of the request, or its rejection of streamed calls. That one observation narrows a model gateway diagnosis to one of two short lists.